Linking a Compliance API activity to a person in your security information and event management (SIEM) tool begins with confirming that `actor.type` is `user_actor`, the case in which the user fields are present. Matching `actor.email_address` against directory email is the fallback for when no stable ID is available. The preferred match uses your identity provider's stable user identifier and an opaque value that ignores email and display-name changes and is identical in all Compliance API endpoints and activity payloads: `actor.user_id`.